Claude Code artifacts are shareable web pages that Claude Code produces from its own work. Anthropic announced the feature as a beta on June 18, 2026, in a changelog entry titled "Claude Code can turn its work into shareable artifacts." The entry summarized the idea as capturing a session in the form of a live page, such as a PR walkthrough or a dashboard, that updates as the work moves on.